**Q: No search on our side, we simply timed each Claude API latency change separately. How do I credit the ones we kept?**

Give each kept change its own measured ratio, meaning the ratio from its individual comparison against the current setup, and label it as measured alone. If you kept prompt caching and a tighter output shape, list two ratios under the result, each marked that way.

The label matters because latency effects don't simply add. A reader who sees unlabeled ratios may take them as shares of the combined result, and a solo measurement doesn't show that. The other attribution method, how the result moves when one change is removed, applies after a search over configurations. Since you didn't run a search, the labeled solo ratios are the right form.